**`acceptEdits` permission mode**

`acceptEdits` is a Claude Agent SDK permission mode that auto-approves file edits. It is written `permissionMode: "acceptEdits"` in TypeScript and `permission_mode="acceptEdits"` in Python. Todo-tracking code uses it when the prompt asks Claude to do real work on a project, such as creating a static website, because that work produces edits to files. The TypeScript options below combine it with a turn limit and the opt-in for the task-tracking tools.

```typescript
options: { maxTurns: 15, permissionMode: "acceptEdits", env: { ...process.env, CLAUDE_CODE_ENABLE_TODO_TOOLS: "1" } }
```